**Choosing a device for an Auto mode gateway test**

An administrator who wants to try the provider's Auto mode review on one machine should avoid changing it for everyone. The Enterprise Admin Console has no way to scope the setting to a group, so the chosen machine shouldn't be signed in to a console organization. Where a profile or a bootstrap server delivers the configuration, edit just that machine's profile or the response served to its user. These steps apply only if the setting was off. Current Claude Desktop versions have it on by default, under the name **Server-side Auto mode checks** (`inferenceGatewayAutoModeServerChecks`).